Even where Zocks, a meeting-intelligence tool, has generated its own agenda or prep, or offers its Default Prompts, none of these stands in for the agenda in an advisor's prep document. Claude is instructed to compose that agenda itself, working from the data it gathered for the client review. The rule covers the Proposed Agenda produced by `/pre-meeting`, a skill in Anthropic's Claude for Financial Advisors plugin for Claude Cowork.